# Decision guide: the list endpoint or the messages endpoint for remote sessions

The Compliance API exposes remote sessions, which are Cowork sessions running in Anthropic-managed cloud environments, through a list endpoint and a messages endpoint. The right one depends on what is needed.

| Need | Endpoint | Reason |
|---|---|---|
| Session metadata across organizations | List | Each entry carries metadata only. |
| A session's transcript | Messages | The list does not include transcript content. |
| A session whose `status` is `pending` | List | The messages endpoint returns 404 for it. |
| The email address in `started_by_user` | List | The messages endpoint always returns null for it. |
| A deleted session | Neither | Deleted sessions are not returned on either endpoint. |

The `pending` row follows from what the state means. It is brief and transient, and it resolves before any transcript content exists, so there is nothing for the messages endpoint to serve yet.

The email row has a condition. `started_by_user` names the person who initiated an agent-owned session, and the list returns that person's address only while they are a member of an organization the key may read. The messages endpoint does not resolve email addresses at all.

For every need that points to the list, the request is a GET to `/v1/compliance/apps/sessions/remote` with the Compliance API key supplied as a bearer token:

```bash
curl https://api.anthropic.com/v1/compliance/apps/sessions/remote \
    -H 'anthropic-version: 2026-10-21' \
    -H "Authorization: Bearer $ANTHROPIC_COMPLIANCE_API_KEY"
```

A job that collects transcripts can start from this listing and leave `pending` entries for a later pass.